Approvals are the main dividing line when choosing how a Claude Managed Agents client with real users executes custom tools. Where no call ever waits for approval, let the session tool runner in the Python, TypeScript or Go SDK do the work. Once a tool carries an `auto` or `always_ask` policy, begin with the "Reference: Custom Tool Loop" pattern, which also covers calls too long for the runner and clients in other languages. A session that starts workflow runs is a separate case, served by the multiagent pattern called "A loop that follows runs".